**I'm new to all this, and our score on the readiness matrix in Anthropic's enterprise AI guide came out at just 12. Is there anything we're supposed to do before trying a pilot?**

There are two things to do first. Anthropic's Enterprise AI Transformation Guide places a total of 8-15 points in the band called Building Readiness, the lowest of its three. An organization there is advised to secure executive sponsorship and establish governance, and only then to launch 1-2 narrow pilots. The order matters in the guide's wording: sponsorship and governance come before the pilots. The matrix scores eight dimensions from 1 to 6 each, so 8 is the lowest possible total, and a score of 12 sits within this band.